A confidence above 0.8 combined with a negative rating triggers the `negative_sentiment` alert in the sentiment example of the Zoom plugin's AI Integration guide, in anthropics/knowledge-work-plugins. The rating comes from sending a transcript segment to OpenAI's `gpt-4` and requesting JSON:

```javascript
const response = await openai.chat.completions.create({
  model: 'gpt-4',
  messages: [{
    role: 'system',
    content: 'Analyze sentiment. Return JSON: {sentiment: "positive|negative|neutral", confidence: 0-1, emotions: []}'
  }, {
    role: 'user',
    content: text
  }],
  response_format: { type: 'json_object' }
});
```

The class that stores each result with a timestamp and raises the alert is `SentimentTracker`.